# Worked example: Claude in Chrome on a mixed-version fleet of Claude Desktop on 3P

An admin manages Claude Desktop on third-party (3P) from the Enterprise Admin Console. Some devices run 20.3155 and others run 20.12914.0, and all of them will soon update to 20.24353.0. Claude in Chrome, Anthropic's browser extension, was turned on earlier with **Enable for your team** on the **Claude in Chrome** page in **Organization settings** on claude.ai. The admin later switched off **Allow local MCP servers** (on the **Connectors** page under **Desktop 3P**), so neither installed release connects to the extension today.

**Goal A: keep the extension off.** The current setup won't survive the update, because **Allow local MCP servers** doesn't affect Claude in Chrome in 20.24353.0 or later. The admin turns off **Enable for your team** first and lets devices update afterward.

**Goal B: start using the extension now.** The admin leaves **Enable for your team** on and turns **Allow local MCP servers** back on. Users who run tasks in **Skip all approvals** will then see different behavior:

- On 20.3155, Claude asks before it uses a site, unless the user turns on **Skip all approvals in Chrome**.
- On 20.12914.0, the rule for 20.10192.0 to 20.12914.0 applies. Claude uses most sites unprompted only when `autoModeEnabled` is `true` and the task's model supports Auto mode. Suppose `autoModeEnabled` isn't `true` here. Claude then keeps asking until February 16, 2027, when Claude Code's built-in safety check ends for all organizations, and uses most sites without asking after that date.

On both releases, sites that Anthropic rates as high-risk still bring a question before each action, and blocked sites remain closed to Claude.